The old connect token of a Claude Enterprise MCP tunnel stays active throughout a replacement. Revoking a token disconnects any install of the tunnel stack that uses it, so the Owner who creates the new token leaves the old one in place. Revocation waits until every install has been switched to the new token and none depends on the old one.